An architecture firm is moving offices, so the network addresses its staff connect from will change. The systems administrator wants to update the permitted addresses by script and, in the same maintenance window, toggle the Compliance API.

Both tasks map to Admin API requests in the firm's Claude Console organization:

```
POST /v1/organizations/ip_allowlist          # replace the IP allowlist
POST /v1/organizations/compliance_settings   # turn the Compliance API on or off
```

The first call replaces the allowlist, so the administrator should send the set of addresses the firm intends to keep. Each request affects how the organization is protected or monitored, which puts it among the sensitive actions. These are meant to be sent with an access token that has the `org:admin` scope, a short-lived credential that limits harm from a leak. An API key is refused for them by default.